**Q: What safeguards come with Anthropic's AI Governance Plugin for legal teams?**

The README of `ai-governance-legal`, in Anthropic's claude-for-legal repository, describes three.

First, citations are tagged by source, so the reviewing lawyer knows which ones came from a research tool and which ones need checking. Second, privilege markers are applied conservatively, in the README's words "so nothing waives by accident." Third, consequential actions are gated behind explicit confirmation, and the README names filing, sending and executing as those actions.

These safeguards sit alongside the plugin's basic rule that every output is a draft for attorney review and not a legal conclusion. A lawyer still reviews, verifies and decides.